**Looking up an organization's Messages API rate limits**

An administrator who wants to see which Messages API rate limits apply to their organization on the Claude Platform can ask the Organization API for the list. The request is a `GET` sent to `/v1/organizations/rate_limits`, a path that names no workspace because the limits it lists are the organization's own. In the Claude Platform Organization API, this operation goes by the name List Organization Rate Limits.